**PDF extraction libraries outside Python**

*We're a Java and Go shop. Anthropic's legal summarization example pulls PDF text with `pypdf`. What's the equivalent for us?*

Anthropic's examples use `org.apache.pdfbox:pdfbox` for Java and `github.com/ledongthuc/pdf` for Go. Here is the library used for each language:

| Language | Library |
| --- | --- |
| Python | `pypdf` |
| TypeScript | `pdf-parse` |
| C# | `PdfPig` |
| Go | `github.com/ledongthuc/pdf` |
| Java | `org.apache.pdfbox:pdfbox` |
| PHP | `smalot/pdfparser` |
| Ruby | `pdf-reader` |
| Rust | `pdf-extract` |

Each library has the same job in the workflow: it extracts the contents of the PDF and converts them to text. The example then removes page numbers and extra whitespace before the text is sent to Claude for summarizing.